One row in a coworking-space operator's security tracker never resolves. The developer's job fetches Claude results daily, and she keeps expecting the conditional access item to be graded by itself, as the single sign-on item is.

That grading will never arrive from a check. In Security posture, the claude.ai page that compares Claude settings with Anthropic's recommended controls, `oauth_conditional_access` is a manual control. A person decides the result of a manual control because Anthropic cannot read the setting, for example when it lives in another vendor's console.

The fix is human. Someone who can attest looks at the real setting and records an attestation, a statement of how the organization stands on the control, on the Security posture page. While no attestation is in effect, a manual control's result is Not attested (`not_attested`).